Installing the official C# client for the Claude API and finding its repository involve two different names. Installation goes through NuGet with one command:

```bash
dotnet add package Anthropic
```

That command adds the package listed at https://www.nuget.org/packages/Anthropic, which has been the official Anthropic C# SDK since version 10+ (releases 3.X and below under that name were tryAGI's community-built SDK, now published as `tryAGI.Anthropic`). On GitHub, the SDK's home is https://github.com/anthropics/anthropic-sdk-csharp. The NuGet package is thus called `Anthropic`, while the repository is `anthropics/anthropic-sdk-csharp`.